A 400K-token document set will not fit in Claude Haiku 4.5, whose context window stops at 200K tokens, and a reply of 100K tokens exceeds that model's 64K max output. Both fit within the limits of its successor. With 1M tokens of context and up to 128K tokens of output, Claude Haiku 5.5 is the Haiku for jobs of that size, while the previous-generation Claude Haiku 4.5 is still served for code that stays on it.